`zip(outputs, eval, strict=False)` pairs each model output with its test item in the code-graded example of the Claude Cookbook recipe "Building evals" (March 3, 2024). The Python code passes each pair to `grade_completion`, an exact-match check against the item's golden (reference) answer, and collects the True/False results in `grades`. The share of `True` values is printed as a percentage. The recipe's three-question leg-counting run printed `Score: 100.0%`.

```python
grades = [
    grade_completion(output, question["golden_answer"])
    for output, question in zip(outputs, eval, strict=False)
]
print(f"Score: {sum(grades) / len(grades) * 100}%")
```